"Couldn't share this session. Try again." is the error Claude Code gives when you try to re-share a session whose link Anthropic turned off, for example after an abuse or copyright review. In that state the cloud or Remote Control session shows its visibility as **Private**. A link that Anthropic has turned off can't be restored.